Three patches to a choir rehearsal planner on Claude Fable 5.1 await a decision. All target preserved-thinking breaks, where the Claude API invalidates `thinking` blocks after an edit to earlier content. Each patch aims at one attribution line, a single edit printed by `prefix_diff.py` when it compares a pair of requests.

The first patch turned its line to MATCH, so it is kept.

The second changed nothing in the pair diff. Either the diagnosis was wrong, or the slice of replayed conversations never exercised that code path. In the second case the developer adds conversations that do reach it; she extends the slice, not the claim.

The third cleared its line but moved the quality eval. She records that outcome and reverts the patch. The one exception is a change made for safety, which is recorded and stays.